Curious about which features ship with Claude Code as plugins, Nikolai runs `/plugin` and reads the dim line under the tabs. It says `1 mod active · first-mod`, naming only the add-on he installed himself, and he concludes there is nothing else.

The line is incomplete on purpose: the `mods active` line omits built-in mods. A mod is a plugin whose event handlers run inside Claude Code, and some of Claude Code's own features, such as `/diff`, are mods. To see the ones his session has, Nikolai runs `/plugin` at the Claude Code prompt and goes to the **Built-in** tab. Before v2.1.333, they are on the **Installed** tab. He can search the tab by a name such as `cc-plugin-diff`, and he can open an unfamiliar plugin's details in `/plugin` to read what it does.